**Q: I'm fairly new to agents. My understanding is that the "Ship your first Managed Agent" workshop promised more than a demo, and also pointed people toward production features. Did I get that right, and what exactly were people supposed to walk away with?**

Yes. The description of this Code w/ Claude 2026 San Francisco workshop, held on May 7, 2026, named three takeaways. The first was a running agent, specifically the incident-investigator agent built during the session on Anthropic's Managed Agents platform. The second was a mental model for the server-side loop of Managed Agents. The third was a roadmap to production features, with subagents, vaults and memory given as examples. Those production features were promised as a roadmap, while the hands-on build covered the Agent, Environment, Session, event streaming and custom tools.